**Native OpenTelemetry tracing in the TypeScript Foundry SDK**

Native OpenTelemetry tracing was added to the client of the Anthropic Foundry SDK for TypeScript in version 0.6.0, released on 2026-10-14. If an app registers a global tracer provider, the SDK creates spans with that provider after the upgrade, and those spans are exported with the rest of the app's traces. Requests also receive trace context headers from the global propagator. To disable the tracing, pass this option to the client:

```ts
openTelemetry: false
```

Setting `ANTHROPIC_OPEN_TELEMETRY=false` disables it as well.